A manufacturing group has many business units, each with a Claude-based maintenance assistant and its own Amazon S3 bucket. A developer's inventory script reports exactly 20 buckets, though she knows there are more.

Her script is reading only the first page. These buckets are customer-owned storage for Enterprise Frontier Safeguards (EFS, in beta), and the Admin API lists them with:

```
GET /v1/organizations/external_storage
```

The newest buckets come first, and a page holds 20 by default, so the oldest ones are those missing from her report. Passing `?limit=` raises the page size to as many as 1,000:

```
GET /v1/organizations/external_storage?limit=1000
```

To continue past any page, she takes the `next_page` value from the response and sends it as `?page=` on the following request. Adding that step lets the script collect the buckets beyond the first page.